Deals at a software company stall each time a sales rep asks for paperwork. The request sits in an inbox, someone sorts it days later, and after signing nobody tracks the document. The sales operations manager wants one system that carries an agreement the whole way.

Spellbook, a legal AI company with Claude-powered contract agents, built a feature for this called autonomous contract management, which Anthropic's case study describes as recently launched. It moves agreements through an organization from the moment a salesperson requests one. The agreement then passes through triage, review, and negotiation, and on to storage and long-term monitoring. The case study says it moves agreements through a company before anyone opens them. By the time a lawyer opens a contract in Spellbook, the AI has often already pulled it in from email, Slack, or Salesforce, flagged the risks, and drafted the redlines, the marked-up proposed edits.